# Style guide for an export pipeline that feeds axt-verify events

Many teams pass Activity Feed exports through scripts before verifying them with `axt-verify events FILE`. That command belongs to Anthropic's verifier for the Access Transparency transparency log (beta) and proves that events you hold are committed in the signed log. It rebuilds each event's leaf, the bytes the log commits to, from the file's contents. A careless transformation can therefore cause exit status `1`, the status reserved for verification failures.

**Do not convert field types.** A documented field that is no longer a string makes the leaf impossible to rebuild, and the event fails.

**Do not repeat field names.** A merge step that writes the same name twice in one event has the same effect.

**Leave `type` alone.** An event without `type`, or with an unrecognized variant of an Access Transparency type, cannot be rebuilt either.

**Do not bother filtering other activity.** Rows of activity types outside Access Transparency are skipped and never counted as failures.

**Write one file per organization.** The check accepts only events whose `organization_uuid` equals the UUID given with `--org`. A parent organization's export spanning several children fails for every child but one, so divide it and run each part separately:

```bash
axt-verify --org 25f6429a-3293-49bf-afed-cb312911554b events one-child-export
```

**Watch for conflicting copies when joining exports.** Within one input, the tool fails an activity `id` found at two different indices, or found twice at one index with different content. If untouched exports show such a conflict, treat it as a finding and do not remove one copy to make the check pass. Scheduled `run` jobs apply a related rule over time: an event in the window that is served with new leaf bytes, a new index, or no index where it had one also exits `1`.